**Halting a project's coordinator and new sessions in Claude Desktop**

Users of Code in Claude Desktop got a way to put a project on hold in the release of 2026-07-21. From settings, they could stop the project's coordinator for the time being and keep new sessions from being spawned. The visible sign of this state was a banner labeled Resume, placed above the message composer. Version v1.24012.0 shipped this control under the name Pause Project.